**Claude is installed on the Grid, but a workspace can't mention it**

Installing the Claude app to an entire Slack Enterprise Grid organization does not by itself let people in a given workspace invite or mention `@Claude`. For Claude Tag to be usable there, the installed app must also be added to that workspace, and the same goes for every other workspace that will use Claude. A Slack Org Owner or Org Admin makes those additions from the Slack organization admin dashboard.